**Hiding feature announcements and enabling tool search in Claude Desktop**

*Hi all, first time rolling out Claude Desktop to a department. I'd like to hide the new-feature announcements, and someone asked me to switch on tool search too. Can both be done centrally?*

Yes, each has a managed configuration key, and both arrived in Claude Desktop v1.21459.0 on 2026-07-14. For MDM (plist or registry) deployment, the boolean `disableFeatureDiscovery` hides feature announcements, and the boolean `toolSearchEnabled` enables tool search. In a local JSON file or bootstrap remote configuration, they live under separate objects:

```json
{
  "featureDiscovery": {
    "disabled": true
  },
  "workspace": {
    "toolSearchEnabled": true
  }
}
```

The announcement key changes name in JSON, to `featureDiscovery.disabled`, while the tool search key keeps its name under `workspace`.